The minimum cacheable prompt length is the smallest prompt size that prompt caching can store, and for Claude Opus 5.5 (`claude-opus-5-5`) it is 512 tokens. A prompt of 512 tokens or more is long enough to qualify, and anything shorter is not cacheable on this model. The threshold is counted in tokens, not in words or characters, and the figure given here is the one for Claude Opus 5.5.